The Val Town plugin in the Claude marketplace bundles platform skills alongside the Val Town MCP server. According to its listing, those skills cover eight areas: HTTP vals, cron/intervals, SQLite, email, OAuth, React UI, third-party integrations and templates. They belong to a plugin whose stated job is building and deploying on Val Town.